**Targeting one agent type or one compaction trigger in Claude Code**

To have a Claude Code hook respond only to the `Explore` agent, or to `Plan`, `general-purpose` or a custom agent of your own, write that agent type as the matcher on `SubagentStart` or `SubagentStop`. To separate compaction by its trigger, use the matcher value `manual` or `auto`; the two events that filter on this trigger are `PreCompact` and `PostCompact`. Without a matcher, each of these hooks runs on every occurrence of its event.